The `anthropic-beta: ce-plugins-2026-09-01` header is accepted but not required on List Plugin Installation Settings, the Plugins API endpoint for Claude Enterprise organizations at `GET /v1/organizations/plugins/{plugin_id}/installation_settings`. Leaving it out has one consequence: the request must then send the `anthropic-version` header. The following call omits the beta header and supplies the version:

```bash
curl https://api.anthropic.com/v1/organizations/plugins/$PLUGIN_ID/installation_settings \
    -H 'anthropic-version: 2026-10-21' \
    -H "Authorization: Bearer $ANTHROPIC_API_KEY"
```